**Briefing: local work with the Ory Agent Plugin**

The Ory Agent Plugin is Ory's plugin for Claude Code. This briefing covers what it offers on a developer's own machine and how that differs from its Ory Network setup skill.

**What runs locally.** The plugin's MCP server, named Ory Claude MCP, is marked in the marketplace listing as running on the user's computer. The ory-local-dev skill runs a local Ory stack with these parts:

- Kratos handles identity.
- Keto handles permissions.
- Hydra handles OAuth2.
- A gateway is available on port 4000.

The purpose of that stack is to let someone build and test an authentication application without an Ory Network project.

**Commands.** The plugin includes three slash commands:

```
/local-up
/local-down
/temporal-up
```

**The Ory Network counterpart.** A separate skill, ory-auth-setup, does use Ory Network. It builds a complete authentication system there and relies on Ory Elements for the UI layer. Its description says to use it when a user wants to add features such as login, registration, account recovery or email verification.

**Telling the two skills apart.** Both concern authentication applications. A developer who has no Ory Network project and wants to build and test fits ory-local-dev, whose stack of Kratos, Keto, Hydra and the gateway runs locally. A developer who wants a full authentication system on Ory Network with Ory Elements fits ory-auth-setup.